# Controlling a tool runner in the Anthropic Go SDK

The tool runner in the Anthropic Go SDK (`BetaToolRunner`, part of the beta Messages client) loops between Claude and your tools: it sends messages, executes requested tools and repeats. It is configured through `anthropic.BetaToolRunnerParams`.

**Bounding the loop.** `MaxIterations` caps the number of API calls so that a run cannot spin out of control. Its default is 0, which means no cap, and the loop then ends only when the model's stop reason ends it.

```go
runner := client.Beta.Messages.NewToolRunner(tools, anthropic.BetaToolRunnerParams{
	BetaMessageNewParams: params,
	MaxIterations:        10, // at most 10 API calls
})
```

**Changing settings later.** The runner exports its `Params` field, so ordinary assignment changes a parameter in the middle of a conversation:

```go
runner.Params.MaxTokens = 2048
runner.Params.MaxIterations = 10
```

**Adding messages.** A new message can go into the conversation by appending to `Params.Messages` or by calling the convenience method `AppendMessages`. Use one form or the other:

```go
msg := anthropic.NewBetaUserMessage(
	anthropic.NewBetaTextBlock("Now check the weather in London too"),
)

runner.Params.Messages = append(runner.Params.Messages, msg)
// or: runner.AppendMessages(msg)
```

**Where the history lives.** By default the runner holds its conversation in a message thread. The alternative is to send the whole history with every request, which you choose at creation time with `DisableThread: true`:

```go
runner := client.Beta.Messages.NewToolRunner(tools, anthropic.BetaToolRunnerParams{
	BetaMessageNewParams: params,
	DisableThread:        true,
})
```

That choice sets the limit on mid-run edits. `System` and `Tools` are fixed for the duration of a run unless `DisableThread` is set.